**Fallback credit: automatic but not assured**

Fallback credit, in the context of server-side fallback (the beta that has the Claude API retry a refusal on another model), is applied by the API itself. Its trace is on the fallback attempt's entry in `usage.iterations`, where cache reads appear in place of cache writes. Two limits apply. The credit can be zero, and there is none at all for a turn served by sticky routing, the behavior that skips the first model on later turns.